More comprehensive memories, better organization, and more discernment about what is worth remembering for a given task: Anthropic reported these results for what it called "our latest models" when announcing memory in public beta. The company tied the results to keeping memory on a filesystem, the approach taken by built-in memory for Claude Managed Agents.